The gap inventory in Anthropic's Claude Code Migration Kit is a single flat table. Implementers grep it before they translate a file; nobody is meant to read it from top to bottom. It holds one row for each site, meaning each place in the code where the target language demands something the old language left implicit. A row gives the file, the symbol, the source construct, the classification, the answer (the target translation), the evidence and the status.